**If Claude produces an answer that includes material pulled through the CoCounsel Legal connector, that output is ours to use however we like, correct?**

That is mistaken. Under the Usage Terms, meaning the terms on the CoCounsel Legal connector's Claude marketplace page, Thomson Reuters content that you access through the connector remains Thomson Reuters content, and so does any output containing it. It stays subject to those Usage Terms and to the Agreement, which is your organization's agreement with Thomson Reuters for CoCounsel Legal. Connecting through the connector gives you no additional rights to the content. The permitted use is also limited: you may use Thomson Reuters content only for your organization's ordinary internal business purposes.